A genealogy app turns family records into long narrative histories. Its backend has a hand-written parser that collects streamed events into content blocks, and the developer is unsure whether a half-written chapter at the end of a stream belongs in the saved result.

With Resumable Messages (beta header `resumption-2026-10-08`), the Claude API feature that continues a paused turn with a resumption token, the stream marks such a block. Each request should be streamed, like other long requests. While building the response from stream events, the parser leaves out of `content` any block that closes with `incomplete: true`. The API replays incomplete blocks on resuming, so they never travel back.

The app could also drop its parser and use the SDK. In Python, `stream.get_final_message()` returns the final message, which has the same fields as a response without streaming.